Users of a grant-finding app for nonprofits do two different things. Some ask which arts grants were announced lately. Others paste a link to a funder's PDF guidelines and ask whether they qualify.

Each case has its own server tool on Claude Platform. The web search tool looks across the web for information beyond Claude's knowledge cutoff and cites its sources, which serves the first group. The web fetch tool retrieves the full content of specified webpages and PDF documents, which serves the group that already has an address.

Because both are server tools, Anthropic's infrastructure runs them and the app needs no handler code. Web search is added to a Messages API request with this Python entry:

```python
tools=[{"type": "web_search_20260209", "name": "web_search"}]
```

Server tools can carry usage-based pricing on top of tokens, and web search is charged per search performed.